**Q: When creating a rollup rule in TRES Finance, am I right that I can skip the start and end dates?**

You are. A creation request has three required top-level fields: `name`, `interval` (`DAY` or `MONTH`) and `rule`, the object that selects the sub-transactions to aggregate. `startDate` and `endDate` are optional, and omitting them makes the rule open-ended. `ruleId` is also optional and is used to edit a pending rule. The tres-rollup-rules skill in the TRES Finance plugin for Claude Code also sets `createdBy` to `AI`, so the audit trail attributes the rule to AI:

```json
{
  "name": "ETH outflow gas — wallet-1 (daily)",
  "interval": "DAY",
  "createdBy": "AI",
  "rule": {
    "internalAccountId": 123,
    "assetId": "ethereum_native",
    "platform": "ETHEREUM",
    "balanceFactor": "OUTFLOW",
    "fees": "ONLY",
    "methodIds": ["0x573ade81"]
  }
}
```